**Q: We have one risk classifier in Claude Approvals, and I'd love it to dig deeper for some rules than for others. Do I have to copy the whole folder and keep two prompts?**

No, an input handles this. In Claude Approvals (public beta, Team and Enterprise plans), an input is a value that a rule can set for a classifier run. Define it under `inputs` in the classifier's `def.yml`, giving it a `default` and either `values` or `min` and `max`:

```yaml
inputs:
  rigor: { values: [quick, thorough], merge: right, default: quick }
```

A rule in `.claude/approvals.yml` sets the input in parentheses after the classifier's name, as in `repo/change_risk(rigor=thorough)`. The `merge` key settles what runs when rules ask for different values on one pull request. In the classifier's prompt, say what each value changes, such as how `quick` differs from `thorough`.